At a distribution company, an accounts clerk has three puzzles at month-end: an entry posted to a month that was already closed, a shipment delivered in June but recorded in July, and an invoice that seems to appear twice. His manager asks him to label each problem correctly.

The journal-entry-prep skill from Anthropic's finance plugin treats these as three separate errors. A wrong-period error is an entry posted to an incorrect or already-closed period, which fits the first case. A cut-off error is a transaction recorded in the wrong period based on its delivery or service date, which fits the June shipment. A duplicate entry is the same transaction recorded twice, and the skill says to check for duplicates before posting. All three appear on the skill's list of 12 common errors to check for.